**Building test fixtures for an Inference hooks server. What shapes of `sensitivity_labels` should I mock?**

Mock four, one per `type`. The object appears in file frames, which Anthropic sends your AI security server for uploads covered by a file check (beta, Claude Enterprise only). It describes the result of looking for Microsoft Purview labels.

```json
[
  { "type": "found", "labels": [] },
  { "type": "unreadable", "reason": "damaged" },
  { "type": "not_applicable" },
  { "type": "not_checked", "reason": "time_limit" }
]
```

Each array entry is one possible value of the object. `found` adds `labels`, both `unreadable` and `not_checked` add `reason`, and `not_applicable` adds neither field. Include fixtures with `"reason": null` for `unreadable` and `not_checked` as well, because that is what arrives when no named reason fits.